An in-flight status line script in Claude Code is one that has started and not yet finished. The status line is the bar at the bottom of the interface that shows what your script prints. If a new update triggers while the script is still running, for example because a new assistant message arrives, Claude Code cancels the in-flight script.